About an hour is the threshold for escalating a write outage on a customer-owned Amazon S3 bucket in the Enterprise Frontier Safeguards (EFS) beta. Past that mark, your Anthropic account team should hear from you twice: immediately, and once more after the bucket is functioning. Fix the bucket at the earliest chance. Your repair doesn't finish the job, since Anthropic must follow it with a recovery, a process that can fail.